Managers get a consistent account brief no matter who built it when the whole sales team runs one shared skill in Claude Cowork. A rep can create it by teaching Claude their ideal customer profile (ICP), section order and opener style, either by editing a plugin skill or by saving a task's work as a skill of their own:

```
Make what we've done in this task so far into a skill, or edit the /account-research skill with my feedback.
```

The customized `/account-research`, which began as the Sales plugin's version, can then be shared with teammates.